Moving plugin tests from his laptop to the build server gave Nikolai three questions: how to get past a first-time trust question that nobody is there to answer, how to run each scenario's script, and how MCP server mocking is controlled.

`claude plugin eval`, which needs Claude Code v2.1.269 or later, has a flag for each one. `--trust-plugin` skips the first-run trust prompt and is intended for CI. `--scaffold` runs each case's `scaffold_script`. Both are off by default, so Nikolai must pass them explicitly. `--mocks <mode>` governs mocking of MCP servers and takes `record`, the default, or `off`.

```bash
claude plugin eval --trust-plugin --scaffold --mocks off
```

Leaving out `--mocks` keeps the `record` mode.